**Q: Claude Team to Enterprise: do we have to go through sales, or can we upgrade ourselves?**

Both routes exist. One is the self-serve flow, where you upgrade the Claude Team organization to Enterprise on your own. The other is the sales-assisted flow, which runs through the Anthropic sales team and is meant for organizations working with an Anthropic account executive on an invoiced or contracted agreement. If you have an account executive and that kind of agreement, use the sales-assisted process; otherwise, look at self-serve. The two differ in their steps and in their timing, so follow the instructions for the route that matches your situation.